A writing assistant lets authors change models partway through a draft session, with Claude Fable 5.1 among the choices. After removing every history edit, the developer reruns the eval, still sees entries in `input_transformations`, and concludes that the fixes failed.

She should sort the entries first. The Claude API applies two separate checks to a replayed `thinking` block under preserved thinking. One compares the conversation sent with the conversation recorded in the block's `signature`; failures appear as `prefix_binding_mismatch`. A separate model check decides whether the current model can read the block at all, which relates to switching models mid-conversation. In the three-arm protocol, Arm 3 is the fixed harness run with `drop_block`, and its zero target covers only `prefix_binding_mismatch` entries. Model-check entries get their own count. If those are all that remain, the zero-mismatch part of her target is met.